A developer is defining a data type to hold the answer that comes back when her service tests a customer-held encryption key with Anthropic. Before writing the parser she wants to know every field she will receive.

The Claude API's Validate External Key endpoint, in the beta organization API, returns an object with three fields. The `type` field is always `"external_key_validation"`, which is also its default. The `status` field is `"success"` or `"failure"` and reports the outcome of Anthropic's encrypt/decrypt roundtrip against the key in the customer's KMS (key management service). The `error` field is a string or null. A sample response looks like this:

```json
{
  "error": "error",
  "status": "failure",
  "type": "external_key_validation"
}
```

Her type therefore needs a fixed `type` value, a `status` with two possible values, and a nullable string for `error`.